An administrator who wants users connected to a managed MCP server with no click has two conditions to check in Claude Desktop. First, devices must run version 20.10192.0 or later, because older versions disregard the `oauth.autoConnect` and `oauth.enterpriseManaged` keys and leave sign-in to a user click. Second, the server's entry needs an OAuth client that the administrator registered, which means choosing **Bring your own client** in the entry's **OAuth** menu.